Once a flagged request has moved a conversation from Claude Opus 5.6, Opus 5.5, or Opus 5 to a less capable model, later messages in that conversation keep going to the less capable model. Returning is allowed whenever the user likes, with one catch: the original request, if it remains in the conversation, can set off the same fallback again, so revising that earlier message first is often useful. The control for going back, in the Claude apps and Claude Code, is the model picker.